Didit is a plugin listed in the Claude marketplace, where it is described as a way to "verify identities, screen for fraud, and monitor transactions in natural language." The plugin is an MCP (Model Context Protocol) server, and according to its listing, the Didit MCP server gives Claude access to a complete identity and fraud stack over natural language.